When several callers need a new Zoom access token at once, only one refresh should run. The Zoom plugin's orchestration guide for Claude achieves this by keeping the in-flight refresh as an optional promise in the token state:

```ts
type TokenState = { accessToken: string; expiresAt: number; refreshing?: Promise<string> };
```

The first caller of `getToken()` starts `refresh()` and stores its promise, later callers are handed the stored promise, and a `.finally()` callback resets the field to `undefined` after it settles. This mechanism is the refresh lock of `TokenBroker`.